**Q: Plugin delete over the Claude API: what exactly goes, and whose plugins can it remove?**

Delete Plugin in the Claude platform's beta organization Plugins API removes the Plugin and every version it holds, and the removal is permanent. The effect is exactly the same as when an administrator deletes the Plugin in claude.ai.

```
DELETE /v1/organizations/plugins/{plugin_id}
```

The endpoint is not limited to organization-owned Plugins. The target may belong to the organization or to a member, and that includes a member who has since left the organization.